Child threads, the context-isolated event streams in which subagents run, are limited to 25 per multiagent session in Claude Managed Agents (beta). Idle threads count toward the 25 along with active ones. A long session that needs more threads has to archive those that have finished their work.